### `MCP_SDK_GENERATION=v1` in Claude Code

`MCP_SDK_GENERATION=v1` is an environment variable setting for Claude Code. When Claude Code v2.1.323 or later starts with it, the v2 client runtime, which connects Claude Code to Model Context Protocol (MCP) servers, runs in compatibility mode. That mode uses the earlier handshake and applies weaker sign-in checks. The setting carries a security cost: a sign-in can complete during an authorization server mix-up attack, and your credentials can cross the network unencrypted. Remove the variable once your MCP servers work without it.